Legacy ZDR (Legacy zero data retention) can extend to supported Covered Models, the Claude models that require data retention, in a product for outside users by two routes. Choose one before Finish setup of the Enterprise Frontier Safeguards (beta) application. You can accept separate terms, which the Verification Portal offers after approval once an organization is set to **Customer use**; with a promptable offering (outsiders prompt the model for open-ended responses), give that access only to eligible customers. Or, if your company has no promptable offering, ask your account team or Anthropic support for the same access without the terms.